A `tool` role message returns a tool's result in Claude's OpenAI SDK compatibility layer. It carries `tool_call_id` and `content`, which may be a string or an array of `text` parts, and all of these are fully supported. Its `name` is ignored. A `function` role message has different rules: its `content` is supported as a string, and `name` must be included even though the value is ignored.